"Which Google one do we have?" asks a developer joining a weather-alert service for sailing clubs. The Rust backend must reach Claude through Google Cloud, and two similar names appear in the team's notes.

The answer depends on who manages the offering, because the Anthropic Rust SDK (beta) has one client for each. Claude Models on Google Cloud (Google managed) uses `vertex` as both Cargo feature and module. Claude Models on Google Cloud (Anthropic managed) uses the Cargo feature `google-cloud`, spelled with a hyphen, and the module `google_cloud`, spelled with an underscore. Both modules are imported from `anthropic::platforms`.

The team turns out to be on the Google-managed offering, so the developer runs `cargo add anthropic --features vertex` and builds the client with a region and a project:

```rust
use anthropic::platforms::vertex;

let client = vertex::ClientBuilder::from_env()
    .region("global")
    .project("my-project")
    .build()?;
```